An event-ticketing agency's copywriting tool reuses whichever client credential is already in memory. Two jobs break with `400 invalid_request_error` and no error code: an internal quality check that the toolmaker wants to fund, and a job for a second client that picked up the first client's token.

Both run into rules of linked billing, in beta on the Claude API, for requests made with a customer's access token:

- **The request sets `bill_to: "self"`.** That setting is refused with a customer's token. Requests that the toolmaker pays for go out as its operator service account, the service account that operates its OAuth app. An organization that Anthropic has limited to billing customers can't pay for requests itself.
- **The request names another user profile.** A request with a customer's token should name only that customer's profile.